Charles Zuo of NYU, a Claude Campus Ambassador in Anthropic's student program, said the role provided "the opportunity to spark meaningful conversations about AI" with students and also with researchers, professors and staff across campus. Zuo described it as exciting to help more people explore how Claude can support their work while advancing awareness around safe, responsible AI.